The Readwise plugin for Claude manages tags in Reader with five tools:

- `reader_list_tags`
- `reader_add_tags_to_document`
- `reader_remove_tags_from_document`
- `reader_add_tags_to_highlight`
- `reader_remove_tags_from_highlight`

The first lists tags. The other four form two add-and-remove pairs, one pair for a document and one for a highlight, so tags can be added to or removed from either kind of item.